An IT administrator at a logistics company receives an application link from the maker of the dispatchers' route-planning assistant, which runs on Claude. The vendor has asked the company to apply to Anthropic. She saves the link, spends two days collecting company details from legal and finance, and only then returns to it.

By that point the link is too old. A software vendor's link for applying for zero data retention or Enterprise Frontier Safeguards (EFS, in beta) opens the Verification Portal, Anthropic's site for applying to programs, and it lasts about an hour.

The workable order is the reverse of what she did. She gathers the details first, since most answers come from other teams. Once she is ready to sit down and apply, she asks the vendor for a new link and opens it within the hour.